**An agent was paused, but nobody received a message**

Suppose an administrator of a self-hosted Claude Managed Agents server discovers that an agent was paused automatically and that no one on the team got an email. Risk detection, the feature in which Claude reviews sessions for risky agent behavior, pauses an agent after a check finds three or more high-risk sessions in 24 hours, if automatic pause is on. A team with email set up should hear about that pause. For a notification that was expected and is absent, the place to turn is Risk detection troubleshooting.